**Can someone convert this legacy usage call to the newer analytics API in Python?**

```
/v1/organizations/usage_report/messages?starting_at=2026-09-01T00:00:00Z&ending_at=2026-09-08T00:00:00Z&group_by[]=model&bucket_width=1d
```

The equivalent on the beta Usage and Cost Analytics API is:

```python
import anthropic

client = anthropic.Anthropic()

rows = client.beta.organization.analytics.usage.list(
    starting_at="2026-09-01T00:00:00Z",
    ending_at="2026-09-08T00:00:00Z",
    time_bucket_width="1d",
    group_by=["model"],
    limit=1000,
)

for row in rows:
    print(f"{row.starting_at} {row.group.model}: {row.usage.total_tokens}")
```

The dates and the grouping are untouched, while `bucket_width` becomes `time_bucket_width`. `limit=1000` is a page size measured in rows. Each row names its day in `row.starting_at`, its model in `row.group.model` and its token count in `row.usage.total_tokens`. As written, the rows are ranked by `total_tokens`, the default for `order_by`, and not by date.